**The Availability section and model support on Google Cloud**

The Availability section on a Claude feature's page shows which models support that feature. It answers a different question from whether the feature exists on Claude Models on Google Cloud (Anthropic managed), the Anthropic-run Claude API reached through a Google Cloud project. For that question, the offering publishes lists of supported features and a list of unsupported ones. When a needed feature is missing from all of them, the Anthropic account representative is the person who can say whether it is available.